**Q: I'm porting an agent from Python to TypeScript and tried `mcp_servers` and `allowed_tools` in the options. What are they called on this side, and how does the loop look?**

The TypeScript Claude Agent SDK uses camelCase: `mcpServers` and `allowedTools`. Both go in an `options` object inside the single argument to `query`, next to `prompt`, and you iterate with `for await`. In this example `convert` is a tool built with `tool()` and named `convert_units`:

```typescript
import { query, createSdkMcpServer } from "@anthropic-ai/claude-agent-sdk";

const converterServer = createSdkMcpServer({
  name: "converter",
  version: "1.0.0",
  tools: [convert]
});

const prompt = "How many pounds is 5 kilograms?";

for await (const message of query({
  prompt,
  options: {
    mcpServers: { converter: converterServer },
    allowedTools: ["mcp__converter__convert_units"]
  }
})) {
  if (message.type === "result" && message.subtype === "success") {
    console.log(message.result);
  }
}
```

`mcpServers` registers the server with Claude, and `allowedTools` pre-approves its tool.